Tokens exported globally in a shell profile can potentially be read by every server launched from that environment, since a local server may inherit the environment of whatever started it. To contain a leak and keep it revocable, each server should hold only its own credential, issued with the smallest scope that works and used nowhere else. Users of local Model Context Protocol (MCP) servers achieve this by passing secrets through the client's per-server config and keeping them out of the shell.